When you assemble or trim a conversation history before sending it to the Claude API, check which entry ends up at the front. A list that begins with an assistant reply, for example after the oldest user message was dropped, breaks the API's ordering rule. The opening item of `messages` must have its `role` set to `user`, as in `{"role": "user", "content": "Hello"}`.